Someone thinking about messaging RAINN's hotline has read that the organization builds its software with AI help, and pauses over one question: would what they write end up being read by that AI? William Bondurant, CTO of RAINN (the Rape, Abuse & Incest National Network), answered this in an interview with Anthropic. He said every survivor-facing channel is encrypted end to end, and that survivor conversations stay inside RAINN's own environment and are never sent to the AI tools RAINN builds with. RAINN's engineers use Claude Code to write integrations such as the one for Signal, but by his account the redaction of personal details runs entirely in RAINN's own system, and a survivor's message is never sent to or stored by Claude.